**A blanket role grant limited to stable features**

Some roles have broad access that covers stable product features only. The RBAC (role-based access control) Roles API in the Claude API, open to Claude Enterprise organizations only, represents this with a blanket mode whose coverage is the set of stable features at the moment a permission is checked. That coverage is a subset of what `capability_access_all` grants, so it excludes `inference_hooks_inspection`, and it brings no model-access entitlements. The List RBAC Role Permissions endpoint reports this mode on an `organization` resource with the action `capability_access_all_ga`.